**Narrowing "Analyze all REITs" into a workable Claude prompt**

Suppose you want Claude to cover real estate investment trusts (REITs) in a financial analysis. The request "Analyze all REITs" is too broad. Pick one slice of the sector, list its tickers, and look over the output before sending further groups. The prompt "Analyze these 5 industrial REITs first: PLD, DRE, FR, TRNO, STAG" does this by naming five companies as the opening batch.